`agent_toolset_20260401` is the agent toolset in Claude Managed Agents (beta), and it can be written as an allow-list. Setting `"enabled": False` in `default_config` turns every tool off, and `configs` then switches individual tools back on by name. Enabling just `read`, `glob` and `grep` produces a read-only specialist such as a code reviewer. In Python, pass this as `tools` to `client.beta.agents.create`:

```python
tools=[{"type": "agent_toolset_20260401",
        "default_config": {"enabled": False, "permission_policy": {"type": "auto"}},
        "configs": [{"name": n, "enabled": True} for n in ("read", "glob", "grep")]}]
```